**Got a prompt I can paste into Claude Cowork for a morning rundown?**

Claude Academy's "Daily bookends" use case suggests this one, run with a Daily folder set as your working folder:

```
Run my morning briefing. Tell me what's on fire, what's due, who's waiting on me, and the three things I should do first. Keep it under a page. Tonight I'll ask you to run /update and you'll write the wrap: what got done, what slipped, and what tomorrow opens with.
```

It asks for four things in the morning, caps the length at a page, and tells Claude what the evening wrap should cover. `/update` is the end-of-day skill in the Productivity plugin, though the prompt also works without that plugin.